**Q: I've written paid social copy for years, and most of my time now goes to concepts and video scripts. From what I can tell, the Ads Creation & Copy - Automations.app plugin goes beyond headlines into that kind of work too. Have I got that right?**

Yes. The plugin's listing in the Claude marketplace describes three kinds of creative work. On the copy side, Ads Creation & Copy - Automations.app writes headlines, hooks, and CTAs (calls to action). For visual formats, it designs ad concepts, both static and carousel. For video, it scripts UGC (user-generated content) video ads. The listing's wording is specific about the output: "static and carousel ad concepts" are what it designs, and UGC video ads are what it scripts.